The competitive-brief skill in Anthropic's marketing plugin lists five positioning pitfalls to avoid. The first is positioning against a competitor rather than for a customer need. The second is claiming too many differentiators, and the skill says to pick the 1-2 that matter most. The remaining three are using category jargon the customer does not use, positioning on features rather than outcomes, and changing positioning too frequently, which confuses the market.